Seedance 2.0 Reference-to-Video (R2V) may drop fine print and engravings on a product as it moves, the QuickDesign skill in anthropics/claude-plugins-community cautions. Brand wordmarks, hallmarks like "925", model numbers and care labels are not guaranteed pixel-faithful preservation across motion. For ads where label fidelity matters, the skill gives three steps: first make sure the source banana edit (or the first-frame reference) shows the text legibly, then mention the specific text by name in the prompt, and finally check the rendered first and last frames.